# Code review: looking up a service account from a shell script

**Change under review.** The script calls Get Service Account, a beta organization endpoint of the Claude API, to read a non-human identity by its ID:

```bash
curl https://api.anthropic.com/v1/organizations/service_accounts/$SERVICE_ACCOUNT_ID \
    -H 'anthropic-version: 2026-10-21' \
    -H "Authorization: Bearer $ADMIN_KEY"
```

The author's description says that `ADMIN_KEY` holds the organization's Admin API key.

**Blocking: wrong kind of credential.** `GET /v1/organizations/service_accounts/{service_account_id}` does not accept Admin API keys. It requires an OAuth access token whose scope is `org:admin`. There are two ways to obtain one: run `ant auth login --scope org:admin`, or use a workload identity federation rule. Please pick one and state the choice in the script's comments.

**Suggested form.** The URL and header layout are already correct, so only the bearer value has to change. The usual pattern is:

```bash
curl https://api.anthropic.com/v1/organizations/service_accounts/$SERVICE_ACCOUNT_ID \
    -H 'anthropic-version: 2026-10-21' \
    -H "Authorization: Bearer $ANTHROPIC_API_KEY"
```

Renaming the variable fixes nothing by itself. Whatever it is called, it must contain the `org:admin` OAuth access token, and a comment saying so would help, since `ANTHROPIC_API_KEY` reads like a key.

**Non-blocking: headers.** Another reviewer asked whether `anthropic-beta` is missing. The endpoint lists that header, an array of `AnthropicBeta` values, as optional, so leaving it out is valid. The string header `anthropic-version` is optional too, and sending `2026-10-21` as this script does matches the pattern above.

**Verdict.** Changes requested for the credential only.